Re-checking, in verification of the Access Transparency transparency log (beta), compares a re-read event with what you verified earlier: the Activity Feed must serve it with the same index and the same leaf bytes (the version byte plus canonical JSON). Its coverage is limited to the events a run reads again, so a run that pages through only recent events re-checks just those. For older events, take the copies you saved at the end of earlier runs and verify them again.